**Q: Claude put a chart in my doc using data from one of our connected tools. The chart updates itself when the numbers change, correct?**

It doesn't. Claude Docs, the paid-plan feature for rich-text documents you write with Claude, can pull data from your connected tools into charts and diagrams right in the page. What lands there is a snapshot, not a live feed, so the chart keeps showing the data from when it was pulled.

When you need current numbers, ask Claude to refresh it: have it pull fresh data from your connected tools and update the chart. If the doc supports a weekly meeting, for instance, request a refresh before each meeting.